The earlier Claude in Slack app had its remaining answers removed in workspaces that are not connected to Claude Tag, as reported in the Claude Tag entries of the Claude Code 2.1.334 changelog. The removal includes Pro and Max accounts. In place of an answer, most people now get a notice.